Adapting an Anthropic Terraform provider block from the Claude API to Claude Managed Agents on Amazon Bedrock means removing some lines. With `platform = "bedrock"`, the provider signs requests with AWS credentials and requires `aws_region` and `aws_account_id`. Five arguments have no place on this platform, so delete any that the block contains: `api_key`, `auth_token`, `base_url`, `organization_id` and `profile`.